The Epiq Discover tools for Claude handle document-level work on the Epiq Discover eDiscovery platform. They retrieve a document's metadata, text or markup, along with its history. Tagging and coding are supported, as is management of coding forms. Beyond that, the tools cover promotion to review, summarization, and Bates-numbered productions.